**When I pull a Bundle off a Slack channel, does Claude Tag reset that channel to defaults? Any channels where it's blocked?**

Nothing gets reset. Detaching a Bundle leaves the channel's settings untouched, and so does attaching one. The same holds for a Slack workspace.

On-call is where the requests are blocked. In the Claude Tag API, a beta for Claude Enterprise organizations only, both attach and detach return `400` in two cases:

- The Bundle is the on-call Bundle.
- An on-call setup manages the channel or workspace.

Either condition is enough, so an ordinary Bundle also gets `400` on a channel that an on-call setup manages. Cleanup scripts should skip those channels and workspaces, along with the on-call Bundle itself.